The `Who can tag Claude` row, the scope settings and access bundles are three controls in Claude Tag (Claude in a team's Slack channels) that admins easily confuse. `Who can tag Claude`, on the Claude Tag page, decides which people can address Claude Tag at all. A scope is the organization-wide Slack page, a workspace or a channel, and its enable switch, `Claude Tag version` and guest setting decide where Claude Tag answers. Access bundles, bound to scopes, decide what it can touch: credentials and repositories. Of the three, only access bundles control credentials.